**I used Claude on the shared computer at my library this morning and I'm pretty sure I walked away without logging out. I can't get back there today. Is there anything I can do from home?**

Yes. Log out of all active Claude sessions from any web browser, through Settings > Account on claude.ai. A forgotten login on a shared device is one of the two situations where this option is particularly useful; the other is when you suspect that someone has unauthorized access to your Claude account. The sign-out is immediate and covers every device where you were logged in, your own included, so expect to sign in again afterward. The Claude apps for iOS and Android don't currently offer this option.